A data analyst wants the headline of a report to be one big figure, "412 / 447", and asks whether it can stand there by itself.

The Claude for Manufacturing artifact style guide has a component for this, the stat tile: the one number that matters, shown large, with a plain line under it. The figure does not stand alone, because in the guide's words the context line "is what makes it useful; a number alone is not an answer."

```html
<div class="stat-tile">
  <div class="stat-figure">412 / 447</div>
  <div class="stat-label">Work orders joined</div>
  <p class="stat-context">35 unmatched, all inside a known export window gap.</p>
</div>
```

`.stat-label` names what is counted and `.stat-context` explains it. `.stat-figure` is set in `--font-mono`, at `--text-3xl`, with `tabular-nums`.